**Q: I already set up the regulatory-legal plugin. If I want to tweak one setting, do I have to sit through the whole setup interview again?**

No. The regulatory-legal plugin in Anthropic's claude-for-legal GitHub repository includes a skill for exactly this case, run as:

```
/regulatory-legal:customize
```

It offers guided customization of your regulatory practice profile, the saved configuration describing what you watch and how alerts are filtered. You can change a single item, such as a watched regulator, your materiality threshold or a feed source, without repeating the cold-start interview, which is the first-run setup that builds your watchlist and indexes your policy library. You also avoid hand-editing YAML, because the skill instructs Claude to write the change to the config for you.